A technical writer who doesn't program has been given a folder of Python scripts, SQL queries, and React components to document. He uses Claude for his writing and wonders whether it can read these files as well.

Claude Cowork can understand code files in what Anthropic calls "pretty much any programming language." The named examples are Python (.py), JavaScript (.js), TypeScript (.ts), React (.jsx, .tsx), Java, C/C++, Go, Rust, Ruby, PHP, SQL, and shell scripts, and the list is not exhaustive. Everything in his folder is on it.

Since his goal is a document, the job fits Cowork, which is built for non-coding knowledge work like analysis and document creation. Writing, debugging, and shipping code is the purpose of Claude Code.